An architecture firm's agent lets Claude work through drawings on a very large monitor. The driver returns raw screen captures, and the run stops abruptly when the API rejects one. With the beta computer toolset in the Claude Python and TypeScript SDKs, the SDK never reads or resizes an image. The API rejects an image over the model's limits, and that rejection ends the run. The driver, the firm's subclass of `BetaAbstractComputerToolset20260801`, must scale each `screenshot` image and each `zoom` image before returning it.

Long sessions add a second constraint. One request can come to hold more than 20 images, and the API then holds each image to a stricter limit. A size that was accepted early in a run may therefore be rejected later, so the firm should plan image sizes and screenshot history with that threshold in mind.